**The sentry-autofix host is stateless**

The host server of the sentry-autofix quickstart stores nothing. Its state lives in the Claude Managed Agents session: the session's metadata says which Sentry issue it is for, and its event log says how far the fix got. Webhook retries therefore don't start a second fix. A host that restarted mid-fix picks the session back up the next time the issue is delivered, or when you run the fix command for that issue:

```bash
npm run fix -- SHOP-1A
```